`javascript_exec`, `file_upload`, `read_console` and `read_network` are the four member tools (individual actions) of the Claude API browser toolset, `browser_toolset_20260801`, that start out disabled. Enable one only when both conditions hold: your executor, the code that performs Claude's browser actions, implements it, and the task needs it. `javascript_exec` carries an added warning. It runs with the page's full privileges, so keep it to sessions that hold no credentials.